Familiarity and ease of upkeep lie behind one project rule for the Zoom Meeting SDK for Windows. Windows C++ developers find native Visual Studio projects more standard, can open them by double-clicking the `.sln`, and can inspect or change include directories, library directories and preprocessor defines in the Property Pages UI. They also skip CMake's tooling and configuration step, and the result is friendlier to understand and maintain. On these grounds the Zoom plugin's `zoom-meeting-sdk-windows` skill prefers `.sln` + `.vcxproj` to CMake.